To keep her invoice-processing agent from crashing, a bookkeeper who codes on the side has been splitting every PDF into small pieces before handing it over. Whole files kept producing "JSON message exceeded maximum buffer size of 1048576 bytes".

Her agent uses the Python Agent SDK, where that text belongs to `CLIJSONDecodeError`. It appears when one message from Claude Code is longer than the `max_buffer_size` option. Instead of splitting files, she can raise the limit above its default of 1,048,576 characters:

```python
options = ClaudeAgentOptions(max_buffer_size=64 * 1024 * 1024)
```

This value is enough for a screenshot, and for the Read tool reading a whole PDF up to Read's 20 MB limit. It isn't a guarantee for every case. If the error comes back, for example when the Edit tool works on a very large file, she should set a higher value.